A rotation student has run a quality check on his cells and now faces a folder of results, unsure which file to carry into clustering. The `qc_analysis.py` script of the single-cell-rna-qc skill, in Anthropic's Bio-Research plugin, saves its outputs to `<input_basename>_qc_results/` by default, or to the directory given by `--output-dir`. Three of the files are plots. `qc_metrics_before_filtering.png` holds the pre-filtering visualizations, `qc_filtering_thresholds.png` shows the MAD-based threshold overlays, and `qc_metrics_after_filtering.png` shows post-filtering quality metrics. The other two files are datasets. `<input_basename>_filtered.h5ad` is the clean, filtered dataset ready for downstream analysis, so that is the one he wants. `<input_basename>_with_qc.h5ad` is the original data with quality control annotations preserved.